# How to log the shell commands Claude Code runs

Claude Code can pass the commands it spawns through a wrapper program that you name in the `CLAUDE_CODE_SHELL_PREFIX` environment variable. The prefix suits logging or auditing.

**1. Write the wrapper.** Save this as an executable file at `/path/to/logger.sh`:

```bash
#!/bin/bash
echo "$1" >> /tmp/claude-commands.log
exec bash -c "$1"
```

With a bare executable path as the prefix, each command runs as `/path/to/logger.sh '<command>'`. The whole command line arrives as one shell-quoted argument in `$1`, so the last line hands it to a shell for re-evaluation. A wrapper that executes `$1` as though it were a program path breaks stdio MCP (Model Context Protocol) servers that start with arguments, such as `npx -y <package>`.

**2. Set the variable and launch.**

```bash
export CLAUDE_CODE_SHELL_PREFIX="/path/to/logger.sh"
claude
```

**3. Know what the log covers.** Four kinds of command go through the wrapper: Bash tool calls, hook commands, status line commands, and the startup commands of stdio MCP servers. PowerShell hooks and exec-form hooks skip the prefix, so they never appear in this log.

**4. Expect long Bash entries.** For a Bash tool call, `$1` holds the full shell invocation that Claude Code assembles, environment setup included, and not just the command Claude ran.

**5. Tie other output to a session.** Scripts that Claude runs can label their own records with `CLAUDE_CODE_SESSION_ID`. Claude Code sets it automatically in Bash and PowerShell tool subprocesses, hook command subprocesses, and stdio MCP server subprocesses. For Bash, PowerShell, and hooks, the value equals the `session_id` field of the hook JSON input and changes when you run `/clear`.

```bash
echo "build started by session $CLAUDE_CODE_SESSION_ID" >> /tmp/build.log
```